**One Claude API request with prompt caching, medium effort and context edits**

Prompt caching, adaptive thinking, medium effort, a 4096-token output limit and beta context edits all fit in a single Claude API request. The Claude Cookbook notebook "Cost Optimization on the Claude API," published August 9, 2026, sends them together to its Sonnet model (the ID stored in `SONNET`), with `cache_control` at the top level of the request. The Python SDK method it uses is `client.beta.messages.create`:

```python
r = client.beta.messages.create(
    model=SONNET,
    max_tokens=4096,
    messages=messages,
    cache_control={"type": "ephemeral"},
    thinking={"type": "adaptive"},
    output_config={"effort": "medium"},
    betas=["context-management-2025-06-27"],
    context_management={"edits": [{"type": "clear_tool_uses_20250919"}]},
)
```